**Questions and answers: the `aws_review` retention mode on Amazon Bedrock**

These answers are for platforms, meaning companies that serve Claude to their own end customers through Amazon Bedrock and offer Enterprise Frontier Safeguards (EFS). EFS keeps retained prompts and responses in storage that the customer controls, but some end customers don't use it.

**When does a platform need `aws_review`?**
It is needed to serve Claude Fable models or Claude Opus 5.6 to end customers who don't use EFS. Before doing so, the platform sets the retention mode of its AWS account to that value.

**Which command sets it?**
The AWS CLI command is:

```bash
aws bedrock put-account-data-retention --mode aws_review --region us-east-1
```

**Is one run enough?**
Only for a platform that uses a single Region. The mode has to be set in every Region in use, so the command is repeated with a different `--region` value each time.

**Is the mode set on the end customer's project?**
No. It is a setting of the platform's account, and an end customer without EFS needs no Bedrock project at all. Their requests carry one identifier, the ID of the user profile that identifies them to Anthropic.

**Who holds these end customers' requests?**
When requests from an end customer without EFS are retained, Amazon stores them and Amazon reviews them.

**Does that also apply after someone leaves EFS?**
Yes. Once EFS is off for an end customer, storage and review of their retained requests fall to Amazon. The platform sends their requests without a project and sets the project's enrollment to `--opt-in disabled`. Requests that still name the project can then fail with a 400 error.